Inconsistent rendering and visual artifacts are what left-border styling produces in docx-js, according to the S&P Global tear-sheet skill. For that reason no bulleted section of a generated company tear sheet may carry a left-border accent; indentation and text size do the work of making signature sections stand out. The skill is one part of the S&P Global plugin in the anthropics/financial-services GitHub repository.